Claude Sheets, the beta spreadsheet built into Claude for Pro, Max, Ultra, Team, and Enterprise plans, offers two ways to create a sheet. The first is to ask Claude in any chat, for example "Make a hiring budget by team and quarter." The second starts in the Artifacts tab: select the "Sheets" tile, then describe the sheet you want or start with a blank one. If you have the new look, open "Library" and click "New" instead of going to the Artifacts tab.